Backgrounding a Claude Code session, for example with `/background`, leaves its launch configuration in force. MCP servers stay configured because `--mcp-config` and `--strict-mcp-config` are passed along. Settings persist through `--settings` and `--setting-sources`, and the fallback model through `--fallback-model`. Extra directories remain available whether they came from the `--add-dir` flag at launch or the `/add-dir` command later. Two more flags make the trip as well: `--plugin-dir` and `--allow-dangerously-skip-permissions`. The resulting background session runs with no terminal attached and is tracked in agent view, a research-preview feature.